**Q: I wrote a regex for the last sentence of Claude's thinking-signature 400 to extract where the history changed. It misses some errors. Is my pattern wrong?**

The sentence itself isn't fixed. With `thinking.block_binding.prefix_mismatch_behavior` set to `"error"` (beta header `thinking-binding-controls-2026-08-01`), a preserved-thinking model such as Claude Fable 5.1 rejects a block whose earlier history changed. The 400 text carries the diagnosis for code that never sees response headers, and usually ends by naming the first changed path:

```text
Content that preceded this block when it was created is missing from this request, starting at `messages.2`.
```

That sentence varies with the kind of edit and is sometimes absent, so make the extracted path optional and locate the edit with a diff of consecutive requests.